Every quarter, tenant administrator Joaquín sends organization owners a memo asking them to please leave one setting alone, and every quarter someone changes it anyway.

Claude for Government has a lock for this, which prevents the levels below from changing a setting. On the tenant Config page (**Settings > Config** in the admin portal), Joaquín expands the setting, chooses **Must use this value**, and saves. Lower levels then see it marked **Locked by** his level and can't change it.

The same steps work at either group level, meaning tenant-wide group settings or organization group settings, although only the **Allowed connectors**, **Approved plugin sources**, and **Blocked plugin sources** lists can be locked for an organization group. Settings that only a tenant administrator can set don't need a lock, so Joaquín can skip those.